The Skill sharing toggle is an organization setting in Claude that lets members share skills with colleagues. Skills are packages of specialized knowledge and workflows that extend what Claude can do. The toggle is on by default for Team plans. It is also on by default for Enterprise plans that haven't set a skills preference. Organizations with HIPAA readiness or other regulated configurations are the exception: both skills and skill sharing are off by default there, and an admin can enable them.